# Product spec: the approval card for a Managed Agents app with async tools

This card appears when a tool call in a Claude Managed Agents session needs a person's decision. The session was created with async tools, so the agent keeps working while calls are open, and so do its scripts, which make the calls.

**R1. The card must not say "Agent paused".** A pending decision holds that call alone. The agent can do other work or reach the same goal differently. Suggested text: "This call is waiting. The agent is still active."

**R2. The card belongs to the tool that acts.** That tool has `always_ask`, or our code that performs the action checks the approval. A separate custom tool that asks a person stops nothing.

**R3. The card states what is being approved.** A confirmation covers the call's input. Files, the shell's working directory and shell variables can change through other calls while the card is open. An allowed call can start although an earlier one still waits, so the list of cards must not look like an execution queue.

**R4. Only the buttons decide.** Allow sends this event, and Deny sends `"deny"` (Python):

```python
{"type": "user.tool_confirmation", "tool_use_id": call.id, "result": "allow"}
```

Typing "cancel that" in chat sends a `user.message`, which doesn't answer or cancel a call, except after some stops. The chat must tolerate a late or missing reply, because text in a response that starts or waits for a script might have no `agent.message` event. An "Ask for a report" button makes one more likely.

**R5. At the budget, the card warns first.** To keep the thread's scripts, raise or remove the budget before answering. Otherwise the server ends scripts it had paused for a lot of unread output, and any script that makes another call after its first budget error.